No paid feed is needed for the core features of Anthropic's regulatory-legal plugin, its cold-start-interview skill states: free feeds and file access are sufficient, and a paid feed contributes enrichment and alert import on top. US federal coverage comes from pasting material manually together with one free feed. That feed is the Federal Register API, which the skill in anthropics/claude-for-legal describes as a public endpoint that is always available without an MCP connector.